**Q: My understanding is that in Anthropic's On-Call Kit Claude never chooses the mitigation or closes an incident. Is that right?**

That's correct. The kit's `CLAUDE.md` sets out a division of labor that the README calls "fixed and non-negotiable". Claude gathers evidence, proposes, verifies and communicates. Humans decide what to mitigate and when.

The incident loop follows that split. Claude proposes a fix, a human decides, and a human (or gated automation) deploys it. Incident records, whether your team uses threads, channels, pager incidents or tickets, are always opened by a human. Closing works the same way: Claude confirms in the thread that metrics have returned to normal, and a human closes the incident.